**I copied the Python class name `AnthropicAWS` into my TypeScript project for Claude Platform on AWS. What should the import really look like?**

TypeScript has its own npm package for Claude Platform on AWS, named `@anthropic-ai/aws-sdk`:

```
npm install @anthropic-ai/aws-sdk
```

The client is a default import, written `AnthropicAws`, with only the first letter of `Aws` capitalized:

```typescript
import AnthropicAws from "@anthropic-ai/aws-sdk";

const client = new AnthropicAws();
```

An AWS region and a workspace ID are both required and have no fallback; the environment variables for them are `AWS_REGION` and `ANTHROPIC_AWS_WORKSPACE_ID`. Once constructed, the client works like the first-party one: call `client.messages.create(...)` with a bare model ID such as `claude-sonnet-5-6`.